Token renewals in a meal-planning service sometimes hang for a long time, and a teammate proposes installing another HTTP library with a retry adapter. The service bills each gym that resells it through Linked billing, which belongs to the Claude Platform OAuth beta.

No new dependency is needed: `httpx2` comes with the Anthropic SDK, and Anthropic's Python refresh sample uses it with a tight timeout. It allows up to 2 seconds to connect to `auth.claude.com` and 10 seconds for an answer.

```python
import httpx2

TOKEN_URL = "https://auth.claude.com/v1/oauth/token"
response = httpx2.post(
    TOKEN_URL,
    json=request,  # the refresh request body
    timeout=httpx2.Timeout(10, connect=2),
)
```

The retry adapter should stay out. A refresh replaces the refresh token that was sent, and a replaced token that arrives more than 30 seconds later gets `invalid_grant` and ends the connection. An automatic retry that fires late therefore unlinks the gym, and nothing can bill it until it links again.